**Q: My skill is reviewed and tested. How do I get it to teammates in Claude Desktop for Claude for Government?**

You send the skill file. Open the skill under **Plugins**, then **Skills**. In its menu, select the item that starts with **Show in**, and copy the skill's folder. The file you send comes from that copy.

You have two possible recipients. You can send the file to your teammates directly, or to an administrator, who can deliver it in a plugin (a package of skills and commands).

A teammate who receives the file reads the whole thing first. Then, under Skills, they select **Add** and upload it, which works if the organization allows adding skills.